Which legal terms cover an app that adopts Claude Platform OAuth for its Claude sign-in or Linked billing button? The first is whatever agreement the developer has with Anthropic, such as the Commercial Terms of Service at https://www.anthropic.com/legal/commercial-terms. Alongside it stand the Service Specific Terms at https://www.anthropic.com/legal/service-specific-terms. The service is delivered under both as prerelease software, a Beta Service, so its endpoints, parameters and behavior may change and it might not suit production use.